If you want Terraform to own the API key that Anthropic's telemetry destination sends to your observability platform, an import alone won't give you that. The destination holds on to its request headers after being imported as `anthropic_beta_telemetry_destination`, but their values are never returned by the API and can't appear in generated configuration. To manage them through the Anthropic Terraform provider, a single apply has to carry two settings: the headers in `headers_wo` and a new `headers_wo_version`.